The Grafana MCP Server, an MCP server listed in the Claude marketplace on claude.com, includes tools for logs, traces and requests: `analyze_loki_labels`, `find_error_pattern_logs`, `diff_tempo_traces` and `find_slow_requests`. Two of the names begin with `find_`, one for error pattern logs and one for slow requests. The other two mention Loki labels and Tempo traces, with the verbs `analyze` and `diff` respectively.